**Questions and answers on what the Statsig connector for Claude covers**

*What can Claude look at once it is connected to a Statsig project?*
Through the Statsig connector, Claude can inspect metrics, dynamic configs, experiments and feature flags. It can find a resource by name, go over targeting and configuration history, and pull up whatever experiment results are available.

*Which resource types have their own create, read and update tools?*
Three do. Experiments have `experiment_create`, `experiment_read` and `experiment_update`. Gates have `gate_create`, `gate_read` and `gate_update`. Dynamic configs have `dynamic_config_create`, `dynamic_config_read` and `dynamic_config_update`.

*Do metrics get the same trio?*
In the connector's tool list, the only tool named for metrics is `metric_read`. Logs likewise appear under a single name, `log_read`.

*What else is in the tool list?*
Seven further tools complete it: `search`, `fetch`, `get_context`, `discover_tools`, `api_read`, `api_write` and `api_destructive`. Nine tools for gates, experiments and dynamic configs, plus `metric_read`, `log_read` and these seven, make 18 in total.

*Does the connector cover Statsig products such as segments or Parameter Stores?*
The Claude marketplace listing for the connector says users can discover additional supported operations for dashboards, layers, segments, Parameter Stores, and other Statsig products. None of the 18 listed tool names refers to those products by name.